Requesting higher limits is an option for any organization whose current Claude API limits do not fit its workload. Those limits are the spend limit, which caps monthly cost, and the rate limits, which cap requests and tokens per minute. Both come with a usage tier that is assigned automatically. The Rate limits documentation at `https://platform.claude.com/docs/en/api/rate-limits` covers usage tiers and requesting higher limits.